# How to keep an unattended Claude Code CI job retrying, within limits

A CI job has nobody to resend a request, so Claude Code offers a retry watchdog. This setup turns it on and bounds its waiting.

```bash
export CLAUDE_CODE_RETRY_WATCHDOG=1
export CLAUDE_CODE_RETRY_WATCHDOG_MAX_WAIT_MS=1800000
export CLAUDE_CODE_RETRY_WATCHDOG_MAX_USAGE_LIMIT_WAIT_MS=3600000
export CLAUDE_CODE_RETRY_WATCHDOG_USAGE_LIMIT_RECHECK_MS=300000
```

1. **Enable the watchdog.** It is unset by default. At `1`, `429` and `529` capacity errors keep being retried beyond `CLAUDE_CODE_MAX_RETRIES`, which normally defaults to 10 with a cap of 15. On v2.1.199 or later the watchdog removes that cap and makes 300 the default for transient errors that aren't capacity errors. Some responses still stop the retries, such as a spend-limit `429` (v2.1.239 or later).
2. **Bound capacity waits.** `CLAUDE_CODE_RETRY_WATCHDOG_MAX_WAIT_MS` (v2.1.295 or later) limits how long each request waits out `429` and `529` capacity errors, here 30 minutes. Left unset, the wait is unlimited.
3. **Bound usage-limit waits.** `CLAUDE_CODE_RETRY_WATCHDOG_MAX_USAGE_LIMIT_WAIT_MS` (v2.1.301 or later) has no cap by default. Here a request waits at most one hour for a plan limit, such as the session or weekly limit, to reset. A reset further off fails the request immediately, unless usage credits have room or the API couldn't check them. In those cases it is retried and fails if the cap passes first.
4. **Notice an early lift.** `CLAUDE_CODE_RETRY_WATCHDOG_USAGE_LIMIT_RECHECK_MS` (v2.1.305 or later) is the minimum gap between checks of whether the limit is already gone, here five minutes. A check that finds it lifted sends the request at once. Use plain digits from `60000` to `10800000`, since an unset or out-of-range value means no checks.

For the opposite goal, a script that should report failures quickly, lower `CLAUDE_CODE_MAX_RETRIES`.